**`type: "between_tools"` on Claude Sonnet 5.5**

`"between_tools"` is a thinking `type` value on Claude Sonnet 5.5 in the Claude API. With it, every `thinking` block that has text is a progress update, which is a short note that the model writes before a tool call. No beta header is needed for this setting. The response contains no reasoning blocks at all when `type: "between_tools"` is set.